When an organization agrees to share its Claude Code sessions with Anthropic for service improvements such as model training, the choice covers each of its members, because it is one setting for the entire organization. Nobody is left unaware of the decision, since all members are told about the enrollment. These rules apply to the Development Partner Program, Anthropic's optional data-sharing program for eligible organizations.